**Contents of the automatic mount description**

The mount description is short text that Claude Managed Agents adds to the agent's system prompt, one per attached memory store (beta). It lists five things:

- the store's display name
- the mount path, meaning the directory under `/mnt/memory/`
- the access mode, `read_write` or `read_only`
- the store's `description`
- any `instructions` given on the session's `memory_store` resource

No extra request is needed. On Amazon Bedrock, stores are reached through service-run memory tools and are not mounted as directories.